**Q: Once the Prior Authorization Review Skill finishes assessing a request, where does the result get saved, and what am I expected to do with it?**

The result goes to `waypoints/assessment.json`. That file is the output of Subskill 1 (Intake & Assessment) of the Prior Authorization Review Skill in Anthropic's Claude for Healthcare plugin, and it holds the consolidated assessment together with the recommendation. At that point the workflow reaches a human decision point: as the payer professional, you review the AI recommendation and its supporting evidence before proceeding to the decision phase. That phase is handled by Subskill 2 (Decision & Notification), which loads the assessment from Subskill 1.